To find a paper, protocol or regulatory document supplied to a forecast run, a step looks in `sources/docs/`, whose contents are listed in `sources/INDEX.tsv`; to find a registry record, it looks in `raw/ctgov/`. All steps are free to read both, and when no outside tool was allowed they are the only material available. Together they make up the run's files in the Clinical Trial Forecast skill (anthropics/life-sciences), which arrive attached to the task or packed into the skill's `data/` folder.